**I moved Git's folder to the front of `PATH` so Claude Desktop would connect with Git's `ssh.exe`. Shouldn't that be enough?**

No. Putting an OpenSSH client that isn't Microsoft's first on the `PATH` never lets it make the connection for a Claude Desktop SSH remote session on Windows. The client has to be named explicitly.

With Claude Desktop 3.6556.1 or later, an administrator can name such a client, for example the `ssh.exe` of Git for Windows. That takes two settings in machine policy: `sshClientPath`, which holds the client's path, and `sshTransport` set to `system-openssh`. Do this only on devices with one user. Don't name another client on devices that several users share.